An e-learning company generates long course chapters with Claude, and some stop mid-sentence. Those Messages API responses have `stop_reason` set to `max_tokens`, meaning the output reached the request's limit.

The chapter can be completed across requests. The code accumulates the text, then sends the original prompt, an assistant message holding that text, and a user message asking Claude to continue. In Python:

```python
def get_complete_response(client, prompt, max_attempts=3):
    messages = [{"role": "user", "content": prompt}]
    full_response = ""
    for _ in range(max_attempts):
        response = client.messages.create(
            model="claude-opus-5-6", messages=messages, max_tokens=4096
        )
        full_response += next(
            (block.text for block in response.content if block.type == "text"), ""
        )
        if response.stop_reason != "max_tokens":
            break
        messages = [
            {"role": "user", "content": prompt},
            {"role": "assistant", "content": full_response},
            {"role": "user", "content": "Please continue from where you left off."},
        ]
    return full_response
```

The loop ends on any other stop reason, or after three attempts. Requests that enable Resumable Messages (beta) can lose text with this pattern and should use that feature's steps for resuming a turn.